Clearing the system prompt for one multiagent session in the Claude Managed Agents beta does not clear it for every participant. A roster agent that is referenced by ID keeps running exactly as it was created, whatever the session overrides. The coordinator does take the change, and so do its copies, which are written `{type: "self"}`. This split holds for any field overridden at session creation through `agent_with_overrides`.